`claude_chat_id` is the only path parameter of the Claude API's Delete chat compliance endpoint, `DELETE /v1/compliance/apps/chats/{claude_chat_id}`. It is a string holding the chat's ID, which is a tagged ID such as `claude_chat_abc123`. With that example value, the request path becomes `/v1/compliance/apps/chats/claude_chat_abc123`. The chat it identifies is permanently deleted with its messages and files, and the deletion cannot be undone.